A maintenance manager knows that her software vendor publishes its own AI connection, so she is surprised when the plant's initial setup mentions it without walking her through it. This is how the Claude for Manufacturing plugin handles Limble CMMS and Onshape.

Both vendors publish MCP (Model Context Protocol) servers, which makes the systems Tier 1 in reach on the plugin's access tiers. They are still not among the four supported connectors, which are Microsoft 365, Oracle NetSuite, Infor M3 and Autodesk Fusion. The work is split between two skills. Step 12 of the `onboarding` skill reports Limble or Onshape as an option and does not quote the setup steps. The `custom-connector` skill works from those steps and adds the connector when the plant chooses, so the decision to go ahead belongs to her plant.